**Read-only use of Ramp in tax-season-organizer**

The tax-season-organizer skill in Anthropic's Small Business plugin uses Ramp only for reading. Ramp itself can approve bills and mark them ready to sync, but the skill does not use those abilities. Its connector query guide, which describes how to pull data from each connected tool, states the rule directly after mentioning them: "Nothing in this skill writes." The guide then adds, "Read only."